"It parses, but it solves the wrong problem." Amara, who leads QA at a logistics startup, wrote that note beside several Python functions that Claude generated during prompt testing. Her automated check confirmed that each one was syntactically valid, yet nothing in her setup asked whether the function did what the user requested.

The missing piece is a model grader working alongside the code grader. In a prompt evaluation that uses both, the duties are split. The code grader is a programmatic check of format compliance and valid syntax. The model grader, in which a model assesses the output, covers task following: the response should address the user's task, and the code should be accurate. Amara keeps her syntax check as the code grader and adds a model grader so that relevance and accuracy are scored as well.